**Raising the 256-request limit on a Claude apps gateway replica**

*We keep hitting the concurrent request ceiling. Is adding more pods the only fix, or can a single instance take more?*

Either approach works. You can add replicas, or you can lift the limit on each one. For the second option, set the `BUN_CONFIG_MAX_HTTP_REQUESTS` environment variable on the gateway container, for example `BUN_CONFIG_MAX_HTTP_REQUESTS=512`, and then restart the container. The value must be a whole number between 1 and 65535; the default limit is 256.

Keep an eye on memory when you change the number. Each open request occupies memory in the Claude apps gateway process, and a replica that exhausts its memory is killed, dropping all the streams it was holding.